**Cheapest way to let an agent learn from last week's runs?**

*Small team, no infrastructure budget. We use Claude Fable 5 and already have a pile of earlier sessions.*

Give it somewhere to write notes; a Markdown file is enough. Claude Fable 5 performs particularly well when it can record lessons from previous runs and refer back to them.

Your earlier sessions can supply the starting content. Have the model review them with a prompt like this, replacing `[X]` with the notes location:

```text
Reflect on the previous sessions we've had together. Use subagents to identify core themes and lessons, and store them in [X]. Make sure you know to reference [X] for future use.
```

That prompt covers the whole bootstrap: reflection on the history, subagents (helper agents it delegates to) extracting themes and lessons, storage in a named place, and consulting that place later.